A clearing trigger of 30,000 tokens does not hold an agent's context near 30,000 when the retained tool results are large. One research agent reading eight files peaked at 173,137 tokens with that trigger and `keep` of 4, against 335,279 tokens for a baseline with no clearing. Those figures came from the context engineering example in the Claude Cookbook (published March 20, 2026), which ran the Claude API's `clear_tool_uses_20250919` edit under the beta `context-management-2025-06-27`.